**Deleting old Claude Code versions on network storage**

Deleting an old Claude Code version from shared network storage is safe only when no machine can still be running that version. A check for running processes before the deletion isn't enough. Each machine sees only its own processes, so a session on another machine that mounts the same storage goes unnoticed. Such a session reads its executable from disk as it works and crashes if the file is removed.